**Worked example: a performance-focused review before merging**

A developer uses the Engineering plugin from Anthropic's repository anthropics/knowledge-work-plugins and has a source control connector (the placeholder `~~source control`) set up. She shares a pull request (PR) URL and writes "review this before I merge". Both the URL and that phrase are triggers named in the description of the plugin's code-review skill, as are a diff and the question "is this code safe?".

She adds "This is a hot path", one of the skill's own examples of useful context. Its other tips are to specify concerns, as in "Focus on security", and to include tests so that their coverage and quality are checked.

Because source control is connected, the skill tells Claude to pull the PR diff automatically from the URL and to check CI (continuous integration) status and test results. The skill's performance checklist names O(n²) algorithmic complexity in hot paths, and also N+1 queries, unnecessary memory allocations, missing database indexes, unbounded queries or loops, and resource leaks.

Findings go into this template:

```markdown
## Code Review: [PR title or file]

### Summary
[1-2 sentence overview of the changes and overall quality]

### Critical Issues
| # | File | Line | Issue | Severity |
|---|---|---|---|---|
| 1 | [file] | [line] | [description] | 🔴 Critical |

### Suggestions
| # | File | Line | Suggestion | Category |
|---|---|---|---|---|
| 1 | [file] | [line] | [description] | Performance |

### What Looks Good
- [Positive observations]

### Verdict
[Approve / Request Changes / Needs Discussion]
```

Rows under Critical Issues carry a severity, while rows under Suggestions carry a category such as Performance.